**Before I write any code: what's the smallest sequence of calls that gets a Claude Managed Agents session running from the Ruby gem?**

Two steps, assuming you already have an environment. First, `client.beta.agents.create` makes the agent, a reusable and versioned object that holds the `model`, the `system_` prompt and the `tools`. Second, `client.beta.sessions.create` starts a session that references this agent and an environment:

```ruby
session = client.beta.sessions.create(
  agent: {type: "agent", id: agent.id, version: agent.version},
  environment_id: environment.id
)
```

The order is fixed, because a session needs an agent that already exists. Agents are persistent, so run the first step once during setup, store the ID, and pass it to each later session. Keep `agents.create` out of the request path.